**Timeline of a first run with the computer-use-best-practices quickstart**

This sequence follows a developer trying the macOS computer-use demo in the computer-use-best-practices folder of Anthropic's anthropics/claude-quickstarts repository.

**Before anything runs.** The developer prepares a disposable macOS virtual machine, as the README instructs. It names UTM and Parallels as supporting macOS guests. Its authors use them internally for this purpose, but state no affiliation with either and no endorsement over alternatives.

**Setup.** One route is the guided walkthrough that starts with `/first-run` once the folder is open in Claude Code. The other begins by installing the dependencies:

```bash
python -m pip install -r requirements.txt && python -m playwright install chromium
```

**Key.** The API key goes into a `.env` file at the repo root, made with `cp .env.example .env` and then edited. Exporting `ANTHROPIC_API_KEY` in the shell works instead.

**Launch.** The sample task takes over the real mouse and keyboard:

```bash
python -m computer_use "open TextEdit and type hello world"
```

**First screenshot.** If the system is macOS 15 (Sequoia) or later, a dialog about "bypass the system private window picker" appears, and the developer clicks Allow. It reauthorizes legacy screen-capture APIs at the macOS level, separately from the Screen Recording toggle.

**Afterwards.** The run's trajectory has been recorded under `runs/…` and can be reviewed in the Streamlit viewer. To try tools by hand there is a FastAPI debug panel. The `bash` and `python` tools are sandboxed by `sandbox-exec`, whose profile can be read in `sandbox/`.

**About a month later.** The window picker dialog returns, and it keeps doing so roughly monthly.